**`taskId` format in Claude Code**

`taskId` is the required identifier in the task that a Model Context Protocol (MCP) server returns for a long-running Claude Code tool call. It may hold at most 1,024 printable ASCII characters and no spaces, so `build-7f3a9c2e` is valid. An ID that breaks the rule fails the call with a tool error beginning `MCP server "<name>" returned a malformed task handle for tool "<tool>"`. The limit was 128 characters before Claude Code v2.1.332, so a server that also serves those versions should keep IDs within 128.